A button in Tomás's guitar tuner app looks clipped on his own iPad, though it seemed fine in simulation. He wants Claude's help with what the real hardware shows.

In Claude Code Desktop on macOS, the iOS Simulator pane (public beta) lets Claude drive simulated devices, but Claude has no control over a physical iPhone or iPad. Testing on real hardware therefore takes two manual steps:

1. Tomás runs the app on the iPad from Xcode himself.
2. He describes what he sees in the conversation, or attaches a screenshot of it.

Claude then works from that description or image. A message such as "the Tune button is cut off at the bottom in landscape," sent with a screenshot, gives Claude the evidence that it can't collect from the device.